**Filtering departments by highest-to-lowest salary ratio**

To list only departments where the top salary is more than three times the bottom salary, a query can join `departments` to `employees`, group with `GROUP BY d.id, d.name`, and filter the groups with `HAVING MAX(e.salary) / MIN(e.salary) > 3`. That SQL needed no retry in the output shown in "Text to SQL with Claude," a Claude Cookbook guide from September 23, 2024, whose Python setup names the model `claude-sonnet-5-5`. All ten departments in the SQLite test database passed the filter. The query came from `generate_prompt_with_self_improvement`, the guide's loop that runs generated SQL and feeds errors back to Claude.